`prompts/FRONTEND_AESTHETICS_GUIDE.md` is a prompt guide in Anthropic's GitHub repository `anthropics/riv2025-long-horizon-coding-agent-demo`. The repository was built for the AWS re:Invent 2025 demo and is now archived, with no further maintenance. The guide opens by saying that it "demonstrates how targeted prompting dramatically improves Claude's frontend generation," a claim it makes without naming a model version. It consists of several prompt sections and says each one can be used to generate more interesting frontend outputs.